Priya runs internal IT at a logistics firm. New hires keep asking which access levels exist in the company's Anthropic organization, and her answer is a spreadsheet that she copies by hand and that is always out of date. She wants her Rust admin tool to read the real list.

The Anthropic Rust SDK exposes role-based access control (RBAC) roles through `client.organization().rbac_roles()`, which has two read methods. `list(RbacRoleListParams)` calls `GET /v1/organizations/rbac_roles` and returns `Page<RbacRole>`, which can replace her spreadsheet. When she needs one role, `retrieve(RbacRoleRetrieveParams)` calls `GET /v1/organizations/rbac_roles/{rbac_role_id}` and returns `RbacRole`.

```rust
// params: RbacRoleListParams; awaiting yields Page<RbacRole>
client.organization().rbac_roles().list(params).await
```

The resource has no create, update or delete method, so Priya's tool can display roles through it but cannot add, edit or remove them.